AI models and product features change, so a learner may want knowledge that stays useful after the next change arrives. Mindsets and mental models are intended to last in this way. Anthropic's education team teaches them in free courses on Claude Academy at academy.claude.com, where they are grouped as the AI Fluency courses.